# Decision Guide: Can the AI Fluency Index Answer Your Question?

Anthropic's AI Fluency Index (February 2026) is a baseline measurement of how people collaborate with Claude. Match your question to a case below before relying on it.

**How Claude.ai users behave in multi-turn conversations.** Use it. This is the sampled population, observed over a single week in January 2026.

**How the general public uses AI.** Do not treat it as a universal benchmark. The sampled users probably lean towards early adopters who are already at ease with AI and may not represent the broader population.

**How behavior shifts across seasons or over time.** One week of data cannot capture seasonal or longitudinal effects.

**How people use other AI platforms.** These fall outside the study, which focused on Claude.ai.

**How developers work in Claude Code.** Proceed with caution. Anthropic's initial analysis found Claude Code conversations consistent with Claude.ai ones, but labeled that finding preliminary. Because Claude Code mostly serves software developers and differs greatly in user base and functionality, Anthropic said more substantial research is needed.

**How newcomers differ from experienced users.** The report did not answer this. Anthropic said it planned cohort analyses comparing the two groups.

**What people do outside the chat.** Anthropic planned qualitative research on behaviors that aren't directly observable in Claude.ai conversations.

**Whether an intervention works.** Causal questions were also left to future work. The report's example was whether encouraging iterative conversations, in which users refine results over several exchanges, leads to greater critical evaluation.